A Claude for Government user who has not yet been given a seat cannot send messages to Claude and has no allowance to view. Such a user needs to ask their organization owner to assign one, which provides the allowance package known as a seat tier. Until then, the **Usage** page signals the situation with the text "No seat tier assigned".